Seven tools appear on the Claude marketplace page of one real-time financial news plugin. The set consists of `fetch_news_by_security` and `fetch_news_batch`, then `search_news` and `search_news_by_metacode`, followed by `list_metacodes`, `format_news` and `onboarding`. All seven belong to the listing for MT Newswires, whose MCP server is described there as covering equities, fixed income, commodities, FX and macroeconomics.